**Q: We've customized our Docker Compose setup for self-hosted Claude Managed Agents quite a bit: renamed project, additional YAML files. How do I make the restore commands see the same stack?**

Export two variables in the terminal that you'll use for every `docker compose` command in the restore.

For the custom project name, export it as `COMPOSE_PROJECT_NAME`.

For extra Compose files, set `COMPOSE_FILE` to the full list, not only the additions. That list includes `docker-compose.yml` and, if you have one, `docker-compose.override.yml`. A stack with an egress file would use:

```bash
export COMPOSE_FILE=docker-compose.yml:docker-compose.egress.yml
```

Each setting is conditional. `COMPOSE_FILE` applies when the stack uses extra files, and `COMPOSE_PROJECT_NAME` applies when the project name is custom.